**Q: I set `disableDesktopLocalSessions` to `false` for Claude Desktop on 3P, yet local Code sessions are still blocked. On another fleet I set it to `true` in the MDM profile and nothing happened. Why?**

Two separate rules can explain this. First, Claude Code has its own managed setting with the same name, and a `false` in the Claude Desktop on 3P configuration does not undo a `true` there.

Second, it matters where configuration comes from. If a bootstrap server or the Admin Console delivers configuration to those devices, that configuration replaces the MDM profile's value, even when it omits this key. On such a fleet, set `disableDesktopLocalSessions` in the bootstrap server's response or the Admin Console itself.